A folder named `session_files`, with a subfolder for each session ID and files named by their file IDs, is a layout for Claude Managed Agents (beta) outputs that keeps untrusted text out of paths. In Python, `os.makedirs` with `exist_ok=True` creates the subfolder. The name reported for a listed file `f` still appears in a printed line, so a person can see which file was saved where, but it never enters the path. That untrusted value is `f.filename`.

```python
out_dir = os.path.join("session_files", session.id)
os.makedirs(out_dir, exist_ok=True)

out_path = os.path.join(out_dir, f.id)  # not f.filename
print(f"Saved {f.filename} to {out_path}")
```